**`rbac_group_ids[]` filter**

`rbac_group_ids[]` restricts `GET /v1/organizations/analytics/user_usage_report`, the legacy Claude API per-user token report for Claude Enterprise organizations, to usage attributed to specific RBAC groups. Each value may be a tagged RBAC group ID (`rbac_group_...`) or a bare group UUID. A row matches if its user belonged to any of the listed groups on the UTC day when the usage occurred. Usage without group attribution never matches. The filter cannot be combined with `group_by[]=claude_tag_user_id`.

```
GET /v1/organizations/analytics/user_usage_report?starting_at=2026-03-01T00:00:00Z&rbac_group_ids[]=<group ID or UUID>
```